**Q: My understanding is that the CDK stack in anthropics/riv2025-long-horizon-coding-agent-demo keeps the Anthropic API key in Secrets Manager and doesn't build a VPC of its own. Have I got that right?**

Yes, on both counts. According to the infrastructure README of that archived demo repository, the AWS CDK stack stores the Anthropic API key in AWS Secrets Manager, and it uses the existing default VPC together with security groups. The third security piece is a pair of IAM roles that the README describes as least privilege: a task execution role and a task role. Because the repository is unmaintained, its top-level README still asks anyone adapting the code to review the IAM policies against their own threat model before deploying to an account with real workloads or data.